`react-email` is the skill in the Resend plugin for Claude that deals with React Email. Its description says to use it when building HTML email templates with React components, when adding a visual email editor to an application using the React Email visual editor, and when rendering emails to HTML. It is one of five skills that the plugin includes.